**Getting a Claude Code mod's drawing to show a changed value**

After a button's `onPress` callback changes a variable, the new value reaches the screen when the mod's `ui.render` hook runs once more and builds a fresh tree of elements from current state. All interactive drawings in Claude Code mods, which are plugins with hook code, follow this pattern of changing state and rendering again. The JavaScript call that requests the rerun is `$.ui.invalidate('ui.render')`:

```javascript
onPress: async () => {
  count += 1
  $.ui.invalidate('ui.render')
}
```